A curriculum developer's draft worksheet has an organizer, a hint and a sentence starter crowded under every question, plus a glossary across the top. She needs to know what to cut. Anthropic's `k12-lesson-differentiation` skill sets a scaffold density cap in its science reference: "Cap embedded scaffolds at 1–2 per task. DO NOT EXCEED."

Only one kind of support counts toward the cap. Embedded scaffolds, printed on every problem or task (an organizer, sentence support or hint text), count. Header-level features do not, including a vocabulary box or a frame for the CER explanation at the top of the worksheet. Teacher-side tools do not count either, such as support stations available on request and conferring prompts.

By that rule her glossary can stay, but three embedded supports per question is over the limit, so at least one has to go.